Enterprise Frontier Safeguards (EFS), when run on Claude Platform on AWS, uses AWS services for both storage and encryption keys. EFS is in beta and writes Sealed Safety Data (prompts, responses and model reasoning, encrypted in Anthropic's format) to storage that the customer owns. On this platform that storage is an Amazon S3 bucket. Customer-managed encryption keys are also available, and they are provided with AWS KMS.